**I only send the access token to Zoom's revoke endpoint, so the refresh token should survive and let me get a new one afterwards. True?**

That belief is mistaken. According to the Zoom plugin's token-lifecycle guide in anthropics/knowledge-work-plugins, revoking through `https://zoom.us/oauth/revoke` invalidates both credentials. The access token, which authenticates API requests, becomes invalid immediately, and so does the refresh token, which would otherwise obtain new access tokens. All API requests made with the revoked token return 401. The guide's table of error codes lists 4741 "Token has been revoked" for an explicitly revoked token, and the action it gives is that the user must re-authorize.